Docker containers and WSL lack physical audio devices, which is a problem for a Zoom Video SDK application running there. The Zoom plugin's guide replaces the missing hardware with virtual devices: an `IZoomVideoSDKVirtualAudioSpeaker` implementation assigned to `session_context.virtualAudioSpeaker` and an `IZoomVideoSDKVirtualAudioMic` implementation assigned to `session_context.virtualAudioMic`. It also turns on `audioOption.connect`, and all three assignments happen ahead of the session join. The guide titles this pattern "Headless Linux (Docker/WSL)".

```cpp
session_context.virtualAudioSpeaker = new MySpeaker();  // receives audio
session_context.virtualAudioMic = new MyMic();          // sends audio
session_context.audioOption.connect = true;
```